# Worked example: watching two MCP tasks and abandoning one

A client uses the Model Context Protocol (MCP) Tasks Extension, in which a server may run a tool call as an asynchronous task. The behavior follows SEP-2663 (Final, created 2026-04-27), which records the design as accepted; the current specification is authoritative for anything changed since.

The client has declared the `io.modelcontextprotocol/tasks` capability and sent `subscriptions/listen` for two tasks, with the IDs `task-a` and `task-b`. The server responds:

```json
{
  "jsonrpc": "2.0",
  "method": "notifications/subscriptions/acknowledged",
  "params": {
    "notifications": {
      "taskIds": ["task-a", "task-b"]
    }
  }
}
```

The `taskIds` array in this acknowledgement states which tasks the server agreed to report on. Here it accepted both.

The client stops polling. Status notifications (`notifications/tasks`) contain the entire task object, so state and final results reach the client without `tasks/get`. Continuing to poll as well would have been allowed.

Later the user abandons `task-b` while it is in progress. The client signals this with a `tasks/cancel` request carrying the string `taskId`, because `notifications/cancelled` MUST NOT be used to cancel a task:

```json
{
  "jsonrpc": "2.0",
  "id": 7,
  "method": "tasks/cancel",
  "params": {
    "taskId": "task-b"
  }
}
```

Earlier, `task-b` had asked for user input through `inputRequests`, the field that carries a server's outstanding requests to the client, and the client had kept a list of the keys it answered. It deletes that list and the rest of its `task-b` state immediately, which a client MAY do as soon as the cancellation is sent. It makes no `tasks/get` call to wait for `cancelled`.

When `task-a` finishes, its notification arrives with status `completed` and the `result`.